`Anthropic.Models.Messages.Batches` is the namespace that contains the Batch API types in the Anthropic C# SDK for the Claude API. Its name extends `Anthropic.Models.Messages`, the namespace of non-beta request and response types such as `MessageCreateParams`, with a final `.Batches` segment. A C# file imports the Batch API types like this:

```csharp
using Anthropic.Models.Messages.Batches;
```